**`zoomSdk.runRenderingContext(options)` in the Zoom Layers API**

`runRenderingContext` starts a rendering context in the Zoom Apps SDK's Layers API. Its `view` option is required and is either `"immersive"` or `"camera"`. The optional `defaultCutout` sets the default cutout shape for all `drawParticipant()` calls in that context. The Zoom plugin's reference in anthropics/knowledge-work-plugins gives one call per mode:

```javascript
// Team mode: removes backgrounds
await zoomSdk.runRenderingContext({ view: 'immersive', defaultCutout: 'person' });

// Presentation mode: keeps backgrounds
await zoomSdk.runRenderingContext({ view: 'immersive', defaultCutout: 'rectangle' });

// Camera mode: affects only your video stream
await zoomSdk.runRenderingContext({ view: 'camera' });
```